A graduate student opens a fresh notebook to compare two long PDF reports with Claude and LlamaIndex. He installs only the main library, then wonders what else he needs before he can import the Claude class and the embedding class.

The Claude Cookbook recipe for LlamaIndex's `SubQuestionQueryEngine` (published March 1, 2024), which answers multi-document questions by splitting them into sub-questions, installs three Python packages:

```python
%pip install llama-index
%pip install llama-index-llms-anthropic
%pip install llama-index-embeddings-huggingface
```

After those three installs, the recipe imports `Anthropic` from `llama_index.llms.anthropic` to use Claude Opus 5.5 as the LLM, `HuggingFaceEmbedding` from `llama_index.embeddings.huggingface` for the embedding model, and classes such as `Settings`, `SimpleDirectoryReader` and `VectorStoreIndex` from `llama_index.core`. The student should run all three lines, not just the first.